Pressmaster users reported several results from their published perspectives, according to Anthropic's case study on the startup: posts reaching hundreds of thousands of impressions, speaking invitations and new business. These outcomes are as reported by users. The case study also notes an engineering use of Claude inside the company, with a growing share of the Pressmaster codebase produced with Claude Code.